**Allowlisting by hostname on GKE, and its trade-off**

Teams running Claude Managed Agents (beta) sandboxes on Google Kubernetes Engine (GKE) with Dataplane V2 can trade open internet access for a set of named hosts reachable on port 443. One protection goes away in the trade: the blocked address ranges of the default mode do not exist here. Whatever address a listed hostname resolves to becomes reachable, which makes trust in each host's DNS the test for listing it. In the `cma-sandboxes` Helm chart, put the names in `egress.fqdnGke.hosts` and give `egress.mode` the value `fqdnGke`.